**Q: Anthropic's Ask Claude assistant is only useful for HR questions, isn't it?**

It is broader than that. Anthropic says in its Enterprise AI Transformation Guide that Ask Claude, its internal knowledge assistant, particularly benefits technical teams, who can debug issues and find technical documentation without waiting on IT support queues. The HR benefits are part of the account too. According to Anthropic, Ask Claude substantially reduces ticket volume for its lean people operations team, which prevents burnout and lets HR professionals spend time on higher-value work such as strategic planning and employee development.